**A server whose token comes from a script**

Kwame builds internal tools for a warehouse operator. The inventory server doesn't use a browser login; a small script produces its access token. He is packaging the server in a plugin for Claude Desktop on 3P (third-party) and plans to reference the script in the plugin's own server file, `.mcp.json`.

For a remote MCP server that takes its token from a script, the field to use is `headersHelper`, and it belongs on a replacement entry in `managedMcpServers` rather than in the plugin's `.mcp.json`. `managedMcpServers` is the administrator setting for MCP servers the organization manages.

Kwame asks the administrator to add an entry with a `transport`, the plugin server's `url`, and `headersHelper`. Because the entry has the same `url` as the plugin's server, Claude Desktop uses it in place of the plugin server.